**We run a mix of newer and older Claude models. Which ones work with cache diagnostics?**

Cache diagnostics, the Claude API feature that reports where two consecutive requests diverged when you investigate a prompt cache miss, supports twenty models. Grouped by family, their IDs are:

- **Fable:** `claude-fable-5-2`, `claude-fable-5-1`, `claude-fable-5`
- **Mythos:** `claude-mythos-5-2`, `claude-mythos-5-1`, `claude-mythos-5`, `claude-mythos-preview`
- **Opus:** `claude-opus-5-6`, `claude-opus-5-5`, `claude-opus-5`, `claude-opus-4-8`, `claude-opus-4-7`, `claude-opus-4-6`, `claude-opus-4-5-20251101`
- **Sonnet:** `claude-sonnet-5-6`, `claude-sonnet-5-5`, `claude-sonnet-5`, `claude-sonnet-4-6`
- **Haiku:** `claude-haiku-5-5`, `claude-haiku-4-5-20251001`

Compare your model IDs with this list exactly. Two entries, Claude Opus 4.5 and Claude Haiku 4.5, appear with dated suffixes.